A purchasing agent gets a call from sales: the machines look free, so can the shop promise a steel part in three weeks? He knows the steel itself takes four weeks to arrive.

The quote-build skill in Anthropic's Claude for Manufacturing plugin sides with him. It lists material lead time as the third step of its delivery-date check and says that it frequently dominates. Its example matches his call: "A four-week steel lead time makes a three-week delivery impossible regardless of what the machines are doing." So Claude weighs material lead time in addition to the hours a job adds and the load already on the work centres. When the requested date fails on material, the skill has Claude say that it cannot be met and give the earliest date that can.